**The Patchstack plugin for Claude: an overview**

Patchstack is a plugin listed in the Claude marketplace, at claude.com/marketplace/plugins/patchstack. Its purpose is to connect a JS/Node project (a project written in JavaScript or built on Node) to Patchstack. According to its listing, that connection has three parts. The plugin checks the packages the project uses for known vulnerabilities, it adds runtime protection, and it produces one link that the person uses to connect a Patchstack account.

Two skills come with the plugin. A skill here means a named task that the plugin includes, each with a description of what it does and when to use it. Their names are `setup` and `next`.

The `setup` skill carries out the three parts just described, and it acts on the current JS/Node project. It looks through that project's packages for vulnerabilities that are already known, puts runtime protection in place, and hands the person a single link for connecting their Patchstack account.

The `next` skill is for the period after setup. It reports where the project's Patchstack setup stands and names the one thing to do now. The listing says to use it after Patchstack setup when the person says "done", "next" or "what now?".

Taken in order, `setup` does the initial work on the project, and `next` reports status and the immediate step once that work has been run.